Three values are needed before a backend service can authenticate to Zoom without a user: an Account ID, a Client ID and a Client Secret. The Authentication Guide in the Zoom plugin for Claude tells developers to note them as the last step of app setup. The earlier steps take place in the Zoom App Marketplace (marketplace.zoom.us), where the developer clicks **Develop**, then **Build App**, and picks the app type named **Server-to-Server OAuth**.